Lokalise, a localization platform, evaluated multiple AI models and then selected Claude as one of its five translation engines. The choice rested on Claude's performance in testing across language pairs, which are combinations of a source and a target language such as English to Portuguese. In the company's case study, which centers on Claude 3.5 Sonnet, CMO Etgar Bonar said, “Claude ranked number one of the models that we tested, consistently delivering the best results across all benchmark metrics.”